To keep a record of what an agent said apart from which tools it called, an application on Claude Managed Agents (beta) reads two kinds of streamed event. With the Anthropic Python SDK, a tool's name is found in `event.name` on events of type `agent.tool_use`. The agent's words sit in `block.text`, on the `"text"` blocks inside `event.content`, and those blocks belong to events of type `agent.message`.

```python
text_parts, tools_used = [], []

# stream was opened with client.beta.sessions.events.stream(session.id)
for event in stream:
    if event.type == "agent.tool_use":
        tools_used.append(event.name)
    elif event.type == "agent.message":
        text_parts += [b.text for b in event.content if b.type == "text"]
    elif event.type == "session.status_idle":
        break
```